**`spend_limits.increase_requests.list` and `.retrieve` (Anthropic Python SDK)**

`client.organization.spend_limits.increase_requests.list(**params)` calls GET /v1/organizations/spend_limit_increase_requests and returns `SyncPageCursor[SpendLimitIncreaseRequest]`. On the same accessor, `.retrieve(spend_limit_increase_request_id)` calls GET /v1/organizations/spend_limit_increase_requests/{spend_limit_increase_request_id} and returns one `SpendLimitIncreaseRequest`. The Anthropic Python SDK nests `increase_requests` under `spend_limits`, but the HTTP path does not: its segment is `spend_limit_increase_requests`, directly after /v1/organizations/.

```python
requests = client.organization.spend_limits.increase_requests.list(**params)
one = client.organization.spend_limits.increase_requests.retrieve(
    spend_limit_increase_request_id
)
```